**Q: Can I force restricted mode on everything I launch from agent view, rather than adding the flag per session?**

Yes. Pass `--restricted` when you open agent view, the Claude Code screen (in research preview) for dispatching and managing background sessions:

```bash
claude agents --restricted
```

Every session you dispatch from that view then starts in restricted mode, as if each one had been launched with the top-level `--restricted` flag. You set it once when opening the view rather than on individual prompts.

This option requires Claude Code v2.1.248 or later, so if you're running an older version, update Claude Code before relying on `claude agents --restricted`.